A teaching assistant running a single-cell workshop gets two raised hands at once. One student's script fails on its very first lines while loading the library. The other student's model trains, but the loss it reports is not a number.

Both problems appear in the quick-diagnosis table of the scvi-tools troubleshooting guide, part of the scvi-tools skill in Anthropic's bio-research plugin.

For the first student, the table lists missing dependencies as the likely cause of an import error, and the quick fix is:

```bash
pip install scvi-tools[all]
```

For the second, the table says a training loss of NaN (not a number) likely comes from bad data or from the learning rate. Its quick fix starts with the data: check for cells or genes whose counts are all zero. The assistant sends the second student to inspect the count matrix for such empty rows and columns.